The cut point is how keep-tail compaction on the Claude API (beta) decides what survives verbatim, and it lives in application code. It is a position the developer picks in the message history. Messages earlier than that position go into the compaction request to be summarized. The message at that position and everything later are kept word for word. No API parameter selects the kept turns, so moving the cut is the way to keep more or fewer of them.